Anthropic's case study on Tribe AI, a startup that builds AI products and agents on Claude for large enterprises, reported a shorter delivery time for customer work. Tribe's customers got a production agent running in their own environment in about one month. The earlier figure for reaching that point was six months.